During a lunchtime demo of a recipe-scaling tool built on the Claude Messages API, someone asks whether Anthropic employees browse interesting prompts whenever they like. The developer presenting wants an accurate reply to give next time.

On Claude Platform, Anthropic personnel access customer content only under defined conditions. Access occurs for two purposes only, safety review and incident response, and human access takes place only under a published reason code, which states why the access happened.

Access Transparency is the feature designed to make such access visible to the customer. For an eligible organization that has it enabled, every view of retained covered content by an Anthropic employee writes an `anthropic_access` activity to the Compliance API Activity Feed. The developer can explain the two permitted purposes and, if Access Transparency is on, point to that feed for the record of views.